`UserProfileAccessType` is a type in the Claude platform's User Profiles API that describes how a platform uses the API on behalf of the entity a profile represents.

```
UserProfileAccessType = "application" or "passthrough"
```

With `application`, the platform sells a product that uses the API behind the scenes, and the profile stands for an individual end-user of that product. With `passthrough`, the platform resells raw inference, and the profile identifies the company it is resold to.